# Troubleshooting: Delete Skill fails on Microsoft Foundry

**Symptom.** A request to Delete Skill, the endpoint in the Claude API's beta reference that removes a skill, returns an error on Microsoft Foundry instead of status 200.

**Compare the request with the Foundry form.** Delete Skill has examples for the Claude API at `api.anthropic.com`, Claude Platform on AWS, Google Cloud (Anthropic managed) and Microsoft Foundry. They share the `DELETE` method and the URL ending `/v1/skills/{skill_id}`, but each has a base URL and credentials of its own. A command copied from another platform may have the wrong host or the wrong authentication header. On Foundry, the path begins with `/anthropic` and the key goes in `api-key`:

```bash
curl https://$ANTHROPIC_FOUNDRY_RESOURCE.services.ai.azure.com/anthropic/v1/skills/$SKILL_ID \
    -X DELETE \
    -H 'anthropic-version: 2026-10-21' \
    -H "api-key: $ANTHROPIC_FOUNDRY_API_KEY"
```

**If the status is 400, open the body.** The error codes listed for Delete Skill are found in the response body as the value of `error.details.error_code`:

| `error.details.error_code` | HTTP status |
|---|---|
| `claude_code_key_creator_not_member` | 400 |
| `organization_on_hold` | 400 |

Logging only the status hides which of the two occurred, so record that nested field as well.

**If neither code is present, consider the general errors.** Every method of the Claude API, Delete Skill included, can also return the general HTTP errors.